A contractor adds a prompt-size check to a client's Go application, which reaches Claude through Amazon Bedrock. He passes the model identifier from the application's configuration, one that begins with `us.`, and every count comes back as a 400 error.

The identifier explains the failure. Token counting on the Bedrock client came to the Anthropic Go SDK in version 2.23.0 on 2026-12-16, through `Messages.CountTokens` and `Beta.Messages.CountTokens`. As reported with that release, Bedrock counted tokens for some models only, and by foundation model ID. For a `us.` inference profile ID it answered 400, and it did the same for any model outside the supported ones.

He should pass the foundation model ID when counting. If the 400 remains, the model may be one that Bedrock does not count, so his code should handle that response.